**The default workspace's `workspace_id` in the Usage and Cost Analytics API**

The default workspace of a Claude Console organization has its own ID with the `wrkspc_` prefix, like every other workspace. In the beta Usage and Cost Analytics API, which reports historical token usage and cost, rows for the default workspace carry that ID in `workspace_id`. The same ID can be passed to the `workspace_ids[]` filter.

```
workspace_ids[]=wrkspc_...
```